"It's a one-line change," says a developer at a music-lesson marketplace who wants Claude to follow the teacher-support team into a new Slack channel. He expects its history and plugins to come along when he swaps the IDs.

They won't. Changing the `slack` argument of `anthropic_beta_claude_tag_slack_channel` replaces the resource. The old channel is removed from Claude Tag for good, and the new one receives none of its sessions or memory. Configuration that Terraform doesn't show, such as the list of plugins, isn't carried over either.

Two steps belong before the apply:

1. Open the old channel in claude.ai and look for configuration that is missing from the Terraform view.
2. Export any transcripts that the team must keep. Transcripts name the channel by its agent ID.

The Claude Tag API is in beta and open only to Claude Enterprise organizations.